**How the Claude API limits usage**

The Claude API, Anthropic's RESTful interface at `https://api.anthropic.com`, enforces two kinds of limits on the organizations that call it. Both exist for the same reasons: to prevent misuse and to manage capacity.

The first kind is the spend limit, a ceiling on money. It is the maximum monthly cost an organization can incur for API usage. The second kind is the rate limit, a ceiling on throughput. Rate limits are expressed in two units: requests per minute, abbreviated RPM, and tokens per minute, abbreviated TPM. The two kinds therefore measure different quantities over different periods. A spend limit counts cost across a month, while a rate limit counts requests and tokens on a per-minute scale.

These limits are grouped into usage tiers. A usage tier is a level that bundles a set of limits, and every tier carries its own spend limits and its own rate limits. The numbers that apply to an organization come from the tier it is on, so two organizations on different tiers should not assume that their figures match.

A developer does not pick a starting tier. The organization is placed on one automatically. That placement is not permanent, because an organization can move to a higher tier over time.